An application that needs more than 20 tools with `strict: true` in one Claude API request exceeds what Claude 5.5 and earlier models allow, but Claude Sonnet 5.6 accepts up to 256. Schemas with many optional or union-type parameters also gain room, since the limits on those don't apply to this model. These are the schema complexity limits. Apart from them, Claude Sonnet 5.6 still enforces the remaining JSON Schema limitations.